After denying a connector last week, an operations manager at a design agency wants to email everyone whom that one denial covered. Some people asked in earlier rounds too, so he has been matching timestamps by hand to guess which requests belong together.

In a Claude Enterprise organization, the List Connector Request Requesters endpoint of the beta Connectors API removes the guesswork. Every entry answered by the same decision carries that decision's `resolution_id`, an identifier prefixed `rsln_`. Passing it in the `resolution_ids[]` query parameter returns only the requests that decision answered:

```
GET /v1/organizations/connector_requests/{directory_connector_id}/requesters?resolution_ids[]={resolution_id}
```

The parameter takes at most 100 values, so several decisions can be covered in one call. Only current members' requests appear. The call needs the header `anthropic-beta: ce-connectors-2026-09-16`, and organizations with HIPAA readiness enabled have no access to this API.